**Q: I'm changing which credential `ant` picks first. Where else does that order have to be updated?**

It has to change in two more places. If you alter the credential order in `getDefaultRequestOptions`, make the same change in `warnIfMultipleAuthSources` and in `credWinner` in `authStatus`. REVIEW.md in anthropics/anthropic-cli, the repository for the `ant` CLI, tells reviewers to report as Important a change to the order in `getDefaultRequestOptions` that those two do not also make. The rule appears under "This repository's own rules", where the instructions for reviewing the repository's hand-written code are kept.